**The Frontend Design plugin: purpose and output**

Frontend Design, identified as `frontend-design`, is one of Anthropic's own plugins for Claude. Its files are kept in the GitHub repository `claude-plugins-official`, which also serves as a plugin marketplace for Claude Code. The plugin sits under `/plugins`, the folder that the repository reserves for internal plugins developed and maintained by Anthropic. Its README credits Prithvi Rajasekaran and Alexander Bricken as authors.

The README states the plugin's purpose in one line: it "Generates distinctive, production-grade frontend interfaces that avoid generic AI aesthetics." That sentence makes two claims. The interfaces are meant to be of production grade, and they are meant to look distinctive rather than generic.

The plugin does its work through a skill. According to the README, Claude uses this skill automatically when the job is frontend work.

The README describes the result as production-ready code and attributes four qualities to it:

1. Bold aesthetic choices
2. Distinctive typography and color palettes
3. High-impact animations and visual details
4. Context-aware implementation

The first three items concern appearance: the overall aesthetic, the type and color, and the motion and visual detail. The fourth concerns how the interface is implemented. All four are the README's own description of what the Frontend Design plugin creates.